A procurement analyst is filling in a comparison table of AI vendors for her manager. Two cells in one row are still blank: which certifications the company holds, and whether it trains its models on what customers submit.

For Anthropic, the maker of Claude for Financial Services, the first cell reads SOC 2 Type II and ISO 27001. Anthropic holds both certifications.

The second cell needs its conditions written out. Anthropic's statement is: "On Team and Enterprise plans, we don't train our models on your data by default." Two limits matter for an accurate entry. The statement names the Team and Enterprise plans specifically, and it describes the default. The analyst should record the plan names and the words "by default" rather than a bare "no."